A founder building appointment software for dentists is asked by a mentor who his competition is, and he can name only the two products that prospects mention on calls. The competitive-brief skill in the product-management plugin from Anthropic's anthropics/knowledge-work-plugins repository defines the competitive set at four levels: direct competitors, indirect competitors, adjacent competitors and substitute solutions.

The two products he named are direct competitors. In the skill's framework, these solve the same problem for the same users in the same way. They are the products customers actively evaluate against his, and they appear in deals, in customer comparisons and in review site matchups.

His list therefore fills only the first level. The other three cover products that solve the problem differently, products that do not compete today but could, and entirely different ways of meeting the underlying need.